**The per-request timeout on subagent API calls**

The per-request timeout limits how long any one Claude API call from a subagent may last in Anthropic's Python orchestration mode example. It is supplied as `timeout=REQUEST_TIMEOUT_SECONDS`, with the constant set to 600 seconds. Because each call carries the bound, a dropped connection degrades just the subagent that lost it, and the overall run does not stall. The limit covers a single request, not the subagent's whole multi-turn loop.

```python
REQUEST_TIMEOUT_SECONDS = 600

with client.messages.stream(
    model=model,
    max_tokens=64000,
    messages=messages,
    timeout=REQUEST_TIMEOUT_SECONDS,
) as stream:
    response = stream.get_final_message()
```